**Q: Some requests to my plugin's language server die after exactly a minute. I never configured that. Is Claude Code doing it, and can I change the limit?**

That matches the default of `requestTimeout`, an optional field in a plugin's `lspServers` config. It sets how many milliseconds Claude Code waits for the language server to answer a request and must be a positive integer. The default is `60000`, so a request that the server never answers fails after 60 seconds. The field requires Claude Code v2.1.288 or later.

To allow 90 seconds, set it in `plugin.json`:

```json
{
  "lspServers": {
    "go": {
      "command": "gopls",
      "args": ["serve"],
      "extensionToLanguage": { ".go": "go" },
      "requestTimeout": 90000
    }
  }
}
```